History and current state come from separate calls in Claude Managed Agents memory stores (public beta). For past states of a memory, which is one stored text file, use the `memory_versions` methods of the Python SDK. For whatever the file holds right now, use `memories.retrieve`, which always answers with the current head.

```python
# history
for v in client.beta.memory_stores.memory_versions.list(store.id, memory_id=memory_id):
    print(v.id)

# current head
mem = client.beta.memory_stores.memories.retrieve(memory_id, memory_store_id=store.id)
```